A token revoke that fails during an MCP tunnel compromise in Claude Enterprise gets reported to your Anthropic account team, whom you contact about the incident in any case. After that contact, you rotate the OAuth tokens and secrets of the servers behind the tunnel. Last, you look for activity that you don't recognize in the saved tunnel logs and in your MCP servers' own logs. These three actions make up notifying Anthropic and investigating.